After `claude-opus-5-6` used up its token allowance and reported partial progress on a set of museum exhibit labels, the curator typed a one-word follow-up. The developer of this collections app wants to know whether the agent resumes with nothing left or gets a new allowance.

Under task budgets (beta, header `task-budgets-2026-03-13`), a budget covers one agentic turn. Any user message that carries no tool results begins a new turn with a fresh budget, and a follow-up sent after Claude ended its turn because the budget ran out is a common case:

```json
{ "role": "user", "content": "Continue." }
```

One caveat affects sizing. Today, the countdown still counts the history of earlier turns while that history remains in the context. The label research from the first turn, if it is still in the conversation, counts against the second turn's budget.